**I lead a team of COBOL engineers. Even with AI doing the analysis, I'd expect us to make the planning calls. Is that how Anthropic sees it?**

It is. Anthropic's article on COBOL modernization says planning is where human judgment becomes essential, because COBOL engineers bring an understanding of regulatory requirements, business priorities, operational constraints and risk tolerance that AI cannot. The work is divided: AI suggests a prioritization based on the risks, dependencies and complexity it identified during analysis. The team reviews those recommendations and decides which components to modernize first, weighing business value, technical risk and organizational priorities. The team also defines the target architecture, code standards and integration requirements for the modernized components.